Listing the namespace after a certificate swap, a developer at a wind-farm monitoring company sees several similar stored credentials and can't tell which are leftovers. Her turbine-alert tool uses a Claude Enterprise MCP tunnel installed with Helm in two clusters. She supplied the certificate authority (CA) and its key herself, and she repeated the issuing step once after a setup error.

Cleanup is the final step of replacing your own CA on Helm, after the old CA is revoked, and it happens in each cluster. Two kinds of Secret go: the old CA's Secret, whose name she recorded from `certificates.caSecret` before changing that value, and any new Secret from the repeated step that ended up unused. Two stay: the `mcp-tunnel` Secret, which holds the stored server certificate, and whichever Secret `certificates.caSecret` now names.